**I'm setting up a new Claude account with a different email. Can I verify it with the phone number my old account used?**

Yes, but you should ask for the number to be unlinked from the old Claude account. That request goes to the Support team. Write to them from an email address you can access, cc the email address of the old account, and ask them to unlink your phone number from it.

If you are already contacting Support this way to cancel a subscription on an account you can't log in to, put the unlinking request in that same message. Unlinking comes after cancelling any paid plan (Pro or Max) and before deleting the old account.